The IT director of a regional hotel group has a plugin she wants @Claude to use in every Slack channel, across several workspaces, and she does not want to configure each one by hand. The config-guide skill of Anthropic's claude-tag-troubleshoot plugin offers two ways. She can add the plugin to the org-level agent, the single base agent that every organization has, or add it to an identity profile bound at org scope. Child agent scopes, the overlays bound to a workspace or a channel, then inherit it automatically. This works because plugins and skills combine as a union along the chain from channel to workspace to organization, and every identity profile bound to a scope in that chain applies. The same two options apply when the thing to roll out everywhere is a skill.